**I'm fairly new to investing and mostly want to research a few securities and keep an eye on prices. Does the Scalable Capital plugin for Claude have tools for that sort of thing?**

It does. For researching securities, the Scalable Capital plugin's tool list includes get_security_quote, get_security_chart and get_security_news. For keeping watch on the market, it includes add_watchlist_item and create_price_alert. These fit the plugin's stated purpose of letting you research securities, review market information, and manage watchlists and price alerts from a chat with Claude. Keep in mind that the listing says Scalable Capital does not provide investment advice and that AI makes mistakes.